The database of a document-search platform stores one identity per client. A new client, an HR software maker, uses Claude for its own staff and also passes it on to the 300 companies that buy its product. Does the developer need one record, or 301?

On Claude Platform the answer is two user profiles, with a record of which is which:

- **Internal use:** these requests go through a workspace with Enterprise Frontier Safeguards (EFS) on, using a profile that the onboarding steps set up for this use only. This applies if the HR maker is eligible and wants EFS.
- **The HR maker's own customers:** these requests go through the workspace without EFS, using the other profile. All 300 companies count together as one customer without EFS, so that profile stays unmarked.

The schema needs two labeled profile IDs for this client.